**I assumed the Compliance API on Claude Enterprise was just an audit log of who signed in. Is that all it gives us?**

No, logins are only one part of it. On Claude Enterprise, the Claude Compliance API exposes an activity feed, a stream of events that covers user logins, admin actions and configuration changes. It also gives access to conversation content, which includes chats, uploaded files and projects. A connected security platform can therefore work with what was said and shared in Claude as well as with who logged in or changed a setting. This holds for Claude Enterprise specifically. For Claude Platform, the Compliance API provides activity feed events, and prompts and model responses are not available.